**Why are archived project tag values missing from the results?**

*I list the values of a project tag key through the Claude Admin API and the archived ones never show up. Can I get them?*

Yes, by adding `include_archived=true` to the query string. On List Project Tag Values, `include_archived` is an optional boolean whose default is `false`, so archived values stay out of the response until you ask for them:

```
GET /v1/organizations/apps/project_tag_keys/{project_tag_key_id}/values?include_archived=true
```

When you move on to later pages with the `page` cursor, repeat the same `include_archived` setting on each request, because a mismatch returns `400`. The project tags Admin API is in beta for eligible Claude Enterprise organizations and needs the header `anthropic-beta: ce-project-tags-2026-10-09`.